**From 3-4 hours to 45 minutes**

Forty-five minutes replaced three to four hours as the time needed to prepare a comprehensive customer synthesis covering analysis, strategy, dashboards and demo videos, a drop stated as 75%. A second task, 30 minutes of checking systems by hand for each deal inquiry, became real-time research. Both gains belong to the sales team at Workato after Claude was given MCP access to the company's business systems, as Anthropic's case study reports.